**Writing a typed model for a Claude Enterprise member**

*Experienced with REST, new to the Admin API. What fields should my member class have, and can `role` be an enum?*

A member record looks like this:

```json
{
  "type": "user",
  "id": "user_01AbCdEfGhIjKlMnOpQrSt",
  "email": "jane@example.com",
  "name": "Jane Smith",
  "role": "user",
  "added_at": "2026-06-12T09:14:03Z"
}
```

Model `role` as a single value, because every member of a Claude Enterprise organization has exactly one organization role. Reads return one of five values: `user` (a standard member), `managed`, `owner`, `membership_admin` or `primary_owner`. The word "user" appears in two places here: as the record's `type`, and as the `role` of this particular standard member. `added_at` is a timestamp.